**Worked example: five weeks in the life of a Claude Managed Agents session**

This timeline follows one Claude Managed Agents (beta) session with no workflow runs open at first. Its sandbox, the environment holding the agent's files and packages, is created on day 0.

**Day 0.** The agent installs packages and starts refactoring. The developer changes course by sending `user.interrupt` and then a `user.message`. After the agent applies the interrupt, the stream shows the `user.interrupt` event and then `session.status_idle`, closing the interrupted turn. Its `stop_reason.type` reads `end_turn`, identical to a turn that ran to completion. The agent's next turn starts from the new message. When the session later sits idle, its sandbox has been checkpointed in full, including the filesystem, installed packages and agent-created files.

**Day 12.** The developer resumes the session and finds the packages and files in place. This time the agent opens a workflow run. The developer interrupts again and waits for the idle event, which does not come: interrupts end no open workflow runs, and a running one can keep the session `running`.

**Day 28.** The session has been used often, yet the deadline is unchanged, because sandbox state lasts 30 days from sandbox creation regardless of activity. The developer asks the agent to write the refactored code and its report to outputs.

**Day 35.** Another message resumes the session. The agent starts in a fresh sandbox, and the old files and installed tools cannot be recovered. The conversation history is intact, since it remains until the session is deleted.